An account manager for a red-team reporting tool pastes an Anthropic link into a calendar invite for next Tuesday's onboarding call. On the call, the customer clicks it and reads **This invitation has expired**, along with advice to ask the vendor for a new one.

The link was a Verification Portal enrollment link, which lets an end customer connect their Claude Platform user profile to their Anthropic organization. It works only until its `expires_at` time, about an hour after creation. The expiry message appears when that time passes before an admin or owner opens the link and logs in.

The tool should create the link at the moment the customer asks for it, such as on a button click in the product, and not ahead of time for a message read later. After an expiry, another call to `POST /v1/user_profiles/{id}/action_urls` returns a fresh link.